After expanding to a second region, a language-practice chatbot vendor sees its first trial call there fail with `storage_bucket_required`. The developer recreates the client's profile twice, and the error stays.

The company uses Enterprise Frontier Safeguards (EFS) on Claude Models on Google Cloud (Google managed). EFS is in beta (Preview, in Google Cloud's wording) and keeps retained prompts and responses in the platform's own bucket. This error calls for two checks on storage and enrollment:

1. The bucket for the request's region is active. The data controls API shows its status, here with the Python SDK and an admin sign-in:

```python
client = anthropic.Anthropic()
controls = client.beta.organization.providers.google.projects.data_controls.retrieve(
    project_number
)
print(controls)
```

2. EFS was turned on for the project, first with Anthropic in the Verification Portal and then through enrollment by Google.

Profile problems show up under a different error, `storage_not_approved`.